**Q: I mostly use Claude Code in the VS Code panel on Windows. Can I turn on Code Mode there?**

Not in the panel. Code Mode is an experimental Claude Code feature in which Claude writes JavaScript that makes several tool calls in one step, and it requires an interactive `claude` session in a terminal. It doesn't work with the VS Code panel, the Desktop app, or cloud sessions. Your installation must also be the native build of Claude Code. Since you are on Windows, one more requirement applies: Git for Windows has to be installed. With those in place, start `claude` interactively from a terminal with Code Mode turned on.